**My chat UI never shows thinking. Can I stop it from delaying the streamed answer?**

*I stream from the Claude Messages API and throw the thinking text away anyway.*

Ask for it to be left out. In the `thinking` field, set `display` to `"omitted"`:

```json
{"thinking": {"type": "adaptive", "display": "omitted"}}
```

A stream then carries no thinking text, which means the answer begins sooner. Both kinds of thinking block, the reasoning blocks and the progress update blocks, arrive empty. This value works without any beta header.

Keep in mind that `"omitted"` does not turn thinking off. The `display` field affects only the text placed in the blocks, so Claude generates the same content and billing is unchanged.